**I'm a solo developer on an individual Anthropic account and can't pull the usage analytics reports. How do I work out where my Claude API money goes?**

Read the code that builds your requests. Individual accounts have no credential for the Usage and Cost Analytics API, and estimating from request-building code is the fallback whenever that credential is missing. It is also the fallback when traffic runs on a cloud platform that those reports don't cover. Go through prompt and tool sizes, inlined documents, loop depth, media, output length, model and `effort`, caching, batching potential and premium-billed parameters. If your app already logs `response.usage`, a representative day of those logs turns several guesses into measurements at no API cost.